Aikido Security is a plugin for Claude Code that appears in the Claude plugin marketplace. It adds security scanning to coding sessions, and the scanning itself is powered by the Aikido MCP server. The plugin looks at code that the user writes or modifies and detects three kinds of problems: SAST vulnerabilities, exposed secrets, and misconfigurations in Infrastructure-as-Code (IaC).